Hundreds of dollars a week and hours of chat with AI characters, run through open-source clients and personal API keys, marked South Korea's most advanced AI users, while many others, especially people over 40, were unfamiliar with the technology. That contrast comes from Anthropic's case study on WRTN, a Claude customer. WRTN's CPO and co-founder, Djay Lee, described it this way: "There's a big gap between early adopters who are really into this technology and the masses who don't know how to use it properly. We focus on bridging that gap."